**`Settings.attribution` type change**

`attribution`, a field of the `Settings` type in the Claude Agent SDK for TypeScript, changed to `boolean | {...}` in version 0.3.281. The value can therefore be either a boolean or an object. TypeScript code that reads `attribution.commit` from returned settings needs a type narrow before the property access.

```ts
function commitAttribution(settings: Settings) {
  if (typeof settings.attribution === 'object') {
    return settings.attribution.commit
  }
}
```